**Terraform's prompt is waiting for "yes" and I'm nervous. What should the plan show?**

*Removing Anthropic's grants from our Frontier Safeguards bucket on Google Cloud. Honestly tempted to abort and disable the key instead, which feels less risky.*

Read the plan for three things: nothing added, nothing changed, and no destroyed resource of any type other than `google_storage_bucket_iam_member`. If anything else shows up, don't approve it. Run this targeted `terraform destroy` only after your Anthropic account team has confirmed that Anthropic has stopped using the bucket.

Your fallback wouldn't do the job. On a customer-owned bucket for Enterprise Frontier Safeguards (EFS, in beta), disabling the encryption key leaves Anthropic's access in place, because the accounts can still list and delete. Ending the access means removing the grants.